An IT trainer at a publishing house wants to know which colleagues have started using Claude, so that she can invite the others to a workshop. She had planned a survey.

The OpenTelemetry export of Claude Desktop on third-party (3P) already identifies users. Every record sent to the company's collector on the streams from the Claude tab, Code sessions, and the app carries two resource attributes:

* `process.owner`: the operating-system login name
* `enduser.id`: the signed-in user's identity, the same one that the app shows in the account menu

Grouping records by `enduser.id` gives her a list of users who appear in the export. Its value depends on the sign-in method, and setting `endUserAttribution` to `false` removes it. The export carries nothing about incognito chats. Both attributes are attached only to the OpenTelemetry export; Anthropic-bound telemetry does not carry them.